**"Streaming a response with server-side fallback": what the example shows**

"Streaming a response with server-side fallback" is a Claude Platform example about streamed Claude API responses in which another model may take over. Server-side fallback means that the switch to another model after a refusal happens on the server. The example covers three things an application can do with such a stream: display the text while it arrives, mark the point at which another model takes over, and find the model that answered. It includes a sample along with the result it produces.